Creating the AgentCore execution role is a manual step that falls between two infrastructure deployments. Before the role is made, the deployer runs the target with an empty role name:

```bash
make deploy-infra AGENTCORE_ROLE_NAME=""
```

Next comes the role itself, built by hand with a Bedrock trust policy, and after that a plain `make deploy-infra` completes the second pass. This two-pass order is prescribed for new forks by the checklist in LEARNINGS.md of anthropics/riv2025-long-horizon-coding-agent-demo, an archived repository that is no longer maintained.